Lena maintains an accounting app with a ledger too wide for the screen. She wants automated browsing to slide the table sideways at the place where it sits, and she wonders how far one step can go.

The `scroll` action in the browser toolset of the Claude beta Messages API scrolls at a viewport position. Its `target` must be a coordinate target, a point in viewport pixels. `scroll_direction` is one of `"up"`, `"down"`, `"left"` or `"right"`. The optional `scroll_amount` counts scroll-wheel notches, from 1 to 10, and defaults to 3. An optional `tab_id` is also accepted.

```json
{
  "scroll_direction": "right",
  "target": {"type": "coordinate", "x": 600, "y": 400},
  "scroll_amount": 5
}
```

This input scrolls five notches to the right at that point. One call moves ten notches at most, and leaving out `scroll_amount` gives three.